A site reliability engineer watches file access on a Linux server where one project folder holds hundreds of saved Claude Code conversations. She wants to know how many get read when a colleague asks Claude Desktop to show them.

The listing comes from `/resume` in an SSH session on Amazon Bedrock. Claude Desktop begins by running `claude auth status` on the host, which opens no session. Version 7.37095.0 or later then skips the sessions it already has for this host and checks up to 60 of the folder's other session files, starting with the newest.

A larger set contributes only names, sizes, and times. Those reach the device for up to the folder's 200 newest session files, or more if the folder's path on the host is over 200 characters long, and for up to 20 files in each of the folder's worktrees.